Back from a client visit, a field engineer has a stack of receipts, a question about how many vacation days she has left, and a doubt about the travel policy. She would like to settle all three without leaving the Claude conversation she already has open.

According to its Claude marketplace listing, the Sana from Workday connector covers these errands. Employees can check pay or time off, find policy answers, submit expenses and manage supported approvals without leaving Claude. One condition applies: the listing says available capabilities depend on the organization's entitlements and configuration. Whether the engineer can file her receipts this way therefore depends on what her employer is entitled to and has configured, and a friend at another company may find a different set of options.